**The `url` image source type**

The `url` source type references an image by its web address in a Claude Messages API request. The block below, a Python dictionary, has only `type` and `url` in its `source` object. It omits the `media_type` and `data` fields that a `base64` block carries, and your code neither downloads nor encodes the image.

```python
image_block = {
    "type": "image",
    "source": {
        "type": "url",
        "url": "https://platform.claude.com/docs/images/vision-example.jpg",
    },
}
```